**Q: A colleague says that after the contact card, Apollo's enrich-lead skill asks what you want to do next and doesn't decide for you. Is she right?**

She is. Once the contact card is presented, the fifth step of the Apollo plugin's enrich-lead skill has Claude ask the user which action to take. Four choices are offered:

1. **Save to Apollo**, which creates the person as a contact.
2. **Add to a sequence**, meaning an outreach sequence.
3. **Find colleagues**, a search for more people at the same company.
4. **Find similar people**, a search for people with the same title or seniority at other companies.

The two searches differ in scope: one stays within the company and the other looks outside it.